An overall score can hide the fact that one change helped some eval cases and hurt others. For a Claude app going through an eval hillclimb, a custom results page beyond `report.html` makes this visible by setting all variants' scores next to each other for each case and marking rises and falls. Readers can sort the rows, or the rows come grouped by the first tag, `tags[0]`, each group carrying its own mean. That layout is the per-case table, placed after the variant rows.